Claude Cookbook's classification recipe serves as a starting point for evaluating a content moderation prompt. Moderation sorts user-generated content into classes, such as allowed and disallowed, which makes it a classification problem. A developer who has built a moderation system with Claude can therefore apply the techniques outlined in that recipe to determine the system's accuracy. The recipe is available at https://platform.claude.com/cookbook/capabilities-classification-guide.